On a shared Mac, macOS may ask non-administrators for an administrator's credentials before Claude Desktop updates, and deploying the `.pkg` won't silence that for all of them. The approach in Claude for Government is to stop self-updating instead, which carries a cost: the agency takes over delivering every new version to all Macs and Windows computers used by the affected group's members. A tenant administrator enables and locks **Block automatic updates** for a directory group containing the Mac's users, after reviewing how membership in several groups is handled, and IT adds `disableAutoUpdates` with the value `true` to that Mac's profile.